**Our identity team is backed up for weeks. Any way to evaluate the self-hosted Claude Managed Agents console before they configure SSO?**

Yes, on a single machine. The self-hosted Claude Managed Agents release comes with a mock sign-in provider, and its purpose here is to let you try the console, the server's browser interface, on one machine without an administrator first setting up sign-in through a real identity provider.

Treat it as the trial route. The regular setup is the administrator's one-time task: single sign-on with the terminal login, HTTPS through a TLS proxy, and the console's address added to the identity provider application.